The admin at an agricultural research company has been told not to roll out company-wide changes to Claude this quarter, yet the plant scientists lost their desktop research app and need a replacement now.

The standard way to enable Claude Science (beta) in Claude has the admin turn on **Chat and Cowork unified**, which goes to everyone with a User, Admin, or Owner role, and then select **Set up** in **Organization settings > Claude Science**.

An organization that wants to keep Chat and Cowork unified off has another route: setting up Claude Science for Cowork. It takes the place of both of those steps, so the admin neither turns on Chat and Cowork unified nor runs the standard **Set up**. The trade-off is that Claude Science for Cowork has fewer features, which he should tell the scientists before choosing it.